**Parsing the shared shape of Claude Compliance API activities**

Code that reads subscription, trusted-device or MCP tunnel events from `GET /v1/compliance/activities` can treat some fields the same way for all of them. The organization identifiers, `organization_id` and `organization_uuid`, may be missing or null. The activity's kind, identifier and creation time, held in the `type`, `id` and `created_at` fields, may be missing. One shared field is not optional and takes any of 12 types, for instance `UserActor`, `APIActor` or `UnauthenticatedUserActor`; that field is `actor`.